**Which MCP types gained which field in SEP-973**

SEP-973, a Final proposal for the Model Context Protocol (MCP) created on 2025-07-15, extends the `Tool`, `Resource` and `Prompt` interfaces with one optional field each, a list of icons:

```typescript
icons?: Icon[];
```

Its other new field, `websiteUrl`, is not added to those three interfaces. Only the `Implementation` object, which describes the MCP implementation itself, receives `websiteUrl`, alongside its own `icons` list. Later protocol changes are documented in the current specification, not in the proposal.